A data analyst has cloned a workshop and has two questions: how to open the on-call screen, and where her agent finds the application log. For Anthropic's "Ship Your First Managed Agent" workshop, `AGENTS.md` answers both.

The dashboard, an on-call view of a fictional e-commerce stack, starts with:

```
streamlit run app.py
```

Its chat panel shows which of the workshop's four parts are on, so she can check her progress there.

The log is mounted in the agent's container at this path:

```
/mnt/session/uploads/app.log
```

According to the README, the Metrics, Logs and Deploys views run out of the box from mock data. The SRE Agent panel begins offline, and bringing it online with Claude Managed Agents is the workshop.